**What leaves Claude's view and what leaves your history**

Claude models with preserved thinking, including Claude Opus 5.6 and Claude Haiku 5.5, tie each thinking block to what came before it. Altering the system prompt, the tools, or an earlier message can invalidate later thinking, and the Claude API request then fails the prefix check and can return a 400 error. Several features handle this by separating what Claude reads from what your code sends.

*Cleared reminders.* A turn-scoped system message is a `role: "system"` message with `clear_at: "next_user_message"` (a beta feature). It follows the user message carrying `tool_result` blocks. When the next user message arrives, even one made only of tool results, the API clears it and Claude no longer reads it. Your `messages` array still carries it word for word. Dropping or rephrasing it invalidates the thinking that follows, so take it out only if it holds something you must remove.

*Cleared tool results.* Context editing clears old tool results, along with any images inside them. The request includes `context_management` with an edit of type `clear_tool_uses_20250919` and the beta header `context-management-2025-06-27`. Doing that work in your own code has a different outcome: clearing, trimming, or re-encoding anything already sent breaks the thinking after it. Your chance to shrink a result or downscale an image comes before its first send.

*Deferred tools.* A tool marked `defer_loading: true` is in the request but outside Claude's context and outside the prefix check. You can add, update, or remove it freely until a message or tool search result refers to it, and from then on each of those is a change. Flipping the flag in either direction changes `tools` as well. Keep one tool or more undeferred, or the request can get a 400 error naming `defer_loading`.